**We're about to clean the old Claude Science desktop app's folders off everyone's laptops. Anything staff should do first, and what should they expect afterward?**

Hold the cleanup until members have rescued their work. The now-closed Claude Science desktop app stores content locally, so a wipe of its folders also destroys the work a member could otherwise add to Claude. Before the wipe, ask each person to add their work at claude.ai/move-claude-science and to copy any other files they want out of the data folder.

Once the wipe is done, a member who was signed out has to sign in again. Any connectors or keys that the wipe deleted, or left unreadable, must be set up a second time.